The docx skill, a Claude skill for Word files shown in Anthropic's guide "How to create Skills," contains a workflow decision tree. For reading or analyzing content, it directs Claude to text extraction or raw XML access. New documents go through the "Creating a new Word document" workflow. One's own document with simple changes uses "Basic OOXML editing." The "Redlining workflow," which implements edits as tracked changes, is the recommended default for someone else's document and is required for legal, academic, business, or government documents.